**Annotated log: three odd turns from a warehouse agent**

The agent below streams responses from the Claude API and defines its tools with `strict: true`, the structured outputs setting that holds a tool's input to its JSON schema. The entries are illustrative.

*Turn 14. Stop reason `max_tokens`; two expected calls absent; one block never closed.*
When a response stops early, a strict call that fails to match its schema is omitted, and the calls that follow it are omitted too. On a stream, the block for that call can stay open. The visible output was far below the limit, which is possible: a `max_tokens` stop can come before the limit is reached, thinking tokens count toward it (thinking is on by default for many models), and so can output that the response doesn't return.

*Turn 22. Ended at a stop sequence; one call present; its `message` value breaks off mid-sentence.*
A stop sequence is caller-supplied text that ends generation. It cuts structured JSON short only where the schema permits that text, as inside a string, and anywhere else it counts as non-matching output. The call survived here because a cut-off call can be kept when it matches the schema.

*Turn 31. Context window limit reached; one call present and valid.*
This is the same hazard as turn 22, and a refusal can produce it too: the call validates, yet a value inside it can be incomplete.

*Action taken on all three turns:* no tool ran, since the loop executes tools only when `stop_reason` is `tool_use`.